**How to prepare a trial run of Linked billing**

Linked billing, a beta feature of the Claude API, bills requests from your product to a customer's Claude organization after that customer approves your OAuth app. Try the flow on an organization of your own first. These steps get the pieces ready.

1. **Finish the app setup.** The OAuth app needs client authentication, an operator service account (the account of yours that sends the billed requests), and a default workspace.
2. **Copy the app's identifiers.** Open the app's page in the Claude Console and take the client ID and the redirect URI from there for your code.
3. **Choose a test customer.** This is a second Claude organization that you own. Having two organizations lets you check which one pays. The test customer has to pay Anthropic directly, either through invoiced billing or with credit that can pay for these requests.
4. **Choose a test user.** This person approves the link on behalf of the test customer, and must hold the Admin or Billing role in the test customer's organization.
5. **Add the test user to the app.** Put the person's Claude email address on the app's **Test users** list. Until the app is live, nobody outside that list can link it.
6. **Get a client assertion.** Requests to `auth.claude.com` need a JWT that your identity provider issues for the app's **Expected audience**. Anthropic's sample requests read it from the file named by `CLIENT_ASSERTION_FILE`, or take it pasted in place of `YOUR_CLIENT_ASSERTION_JWT`.

With these in place, the test user can approve the app, which connects the test customer's organization to one of your user profiles, the records in your organization that stand for customers.